# How to publish an MCP Server Card and make it discoverable

These steps follow the MCP Server Card extension as accepted in SEP-2127 (created 2026-01-21, status Final). A Server Card is a static document that tells Model Context Protocol (MCP) clients who a remote server is and how to reach it, so that they can connect with no prior knowledge of it.

**1. Get the field definitions.** The full specification lives in the GitHub repository `modelcontextprotocol/experimental-ext-server-card`. Treat the TypeScript file `schema.ts` as the single source of truth. The generated `schema.json` and the discovery mechanics in `docs/discovery.md` derive from it.

**2. Write the card.** Supply `name`, `version` and `description`. Add `title`, `icons`, `repository` or `websiteUrl` if you want them. Describe the remote transport endpoints with their URLs, headers, variable templates and supported protocol versions. Namespaced `_meta` data is optional.

**3. Host it.** Any unreserved URI is allowed. The reserved, recommended location appends `/server-card` to the server's streamable HTTP URL:

```text
<streamable-http-url>/server-card
```

**4. List it in an AI Catalog.** An AI Catalog is a protocol-agnostic way to identify AI artifacts, and one catalog can link to or embed several cards. For automated discovery at the domain level, it can be published here:

```text
/.well-known/ai-catalog.json
```

This path uses the IETF `.well-known` URI pattern of RFC 8615, which OAuth 2.0 Authorization Server Metadata (RFC 8414) also uses. Clients can predict the location without knowing the server's configuration, ordinary caches, CDNs and load balancers handle it, and web developers already recognize it.

**5. Check the HTTP details.** Media types, the catalog format, and the CORS and caching guidance for browsers are all specified in `docs/discovery.md` in the extension repository.